A travel booking startup exposes two internal tool servers to Claude. To get things working quickly, a developer allowed the relay in front of them to forward requests to a very wide block of internal addresses. A reviewer now worries that a crafted request could make the relay call some unrelated internal machine.

That attack is server-side request forgery (SSRF). In MCP tunnels on Claude Platform, currently in research preview, the tunnel proxy's primary defense against it is the `upstream.allowed_ips` setting. The recommendation is to fill it with the smallest CIDR ranges (IP address blocks) that cover the MCP servers.

For the startup, the fix is to find the addresses its two MCP servers use and replace the wide block in `upstream.allowed_ips` with the narrowest ranges that still include them.